**Turning connectors off for a single run**

Marcus is about to record a Claude Code tutorial and wants a session without his claude.ai connectors, the MCP connectors that Claude Code fetches itself. Until now he has edited his settings file before each recording and reverted it afterward.

An environment variable does the job per session. Setting `ENABLE_CLAUDEAI_MCP_SERVERS` to `false` turns connectors off for one session:

```bash
ENABLE_CLAUDEAI_MCP_SERVERS=false claude
```

The variable works alongside the `disableClaudeAiConnectors` setting, and whichever of the two turns connectors off, the other can't turn them back on. A `"disableClaudeAiConnectors": false` in a settings file won't restore connectors during Marcus's recording session. The reverse holds too: if any settings file sets `disableClaudeAiConnectors` to `true`, the environment variable cannot re-enable them.